Claude Opus 5.5 can map your understanding of a topic and teach from the point where it breaks. Starting such a session takes two pieces of information: the concept you are stuck on and what you already understand. Claude builds its explanation from that description. A statement like "I understand basic probability but I can't follow base rate arguments" gives it a sharper starting point than "I don't understand statistics." No files are needed for this diagnostic part.